Suppose a company already manages its developers' permissions in Google Cloud IAM and pays vendors through Google Cloud Marketplace, and it now wants the Claude API as Anthropic runs it. Those pieces fit together in a single offering. Requests enter through a Google Cloud project and carry Google credentials, IAM governs access, the Marketplace handles the bill, and Anthropic remains the operator of the API itself. That offering is Claude Models on Google Cloud (Anthropic managed).